**`BetaAnalyticsTokenType`**

`BetaAnalyticsTokenType` is a string type in the Claude platform's beta organization Analytics API, and it has five values. Two of them begin with the prefix `cache_creation.` and differ in `1h` versus `5m`. The remaining three are `"cache_read_input_tokens"`, `"output_tokens"` and `"uncached_input_tokens"`. The full set is:

```
"cache_creation.ephemeral_1h_input_tokens"
"cache_creation.ephemeral_5m_input_tokens"
"cache_read_input_tokens"
"output_tokens"
"uncached_input_tokens"
```